This Claude API error concerns `display`, the setting in `thinking` that controls what thinking blocks show:

```text
thinking.{type}.display: Input should be 'summarized', 'omitted'
```

Either the value is unknown, or it's `"updates"` and the request lacks the beta. Send one of the listed values, or add the `thinking-display-updates-2026-08-18` beta to get progress updates. The value `"titles"`, which requests thinking titles, needs the `thinking-display-titles-2026-12-01` beta.